The S&P Global tear-sheet skill, in anthropics/financial-services, uses one bullet character (•) for every tear sheet type and never mixes in -, ▸ or numbered lists. It distinguishes two kinds of bullets by indent. Synthesis/analysis bullets in Earnings Highlights, Strategic Fit, Integration Considerations and Conversation Starters get a 360 DXA (0.25") left indent with a hanging indent, setting interpretive content apart. Informational bullets in relationship sections use a 180 DXA indent with no hanging indent.